**`headersHelper` and OAuth refresh for MCP servers**

`headersHelper` is a configuration in Claude Code, Anthropic's agentic coding tool, that supports dynamic headers for MCP servers. It was added in version 1.0.119. An earlier MCP change came in version 1.0.110, after which OAuth tokens are refreshed proactively, before they reach their expiration.

```
headersHelper
```